Freelance developer Anneke has collected many Claude Code plugins and suspects that some of them consume tokens even on days when she never uses them. She wants numbers before she decides which to keep.

`claude plugin details`, run from the shell on a loaded plugin such as an installed one, gives her two sets of figures:

```bash
claude plugin details formatter
```

The section `Projected token cost` shows the always-on tokens, which the plugin adds to every session. The section `Per-component (rounded)` breaks the picture down: each skill, agent, and command gets an always-on estimate and an on-invoke estimate. With that breakdown Anneke can see which individual component carries the weight.

One of her plugins has no skills, agents, or commands at all. For that plugin, Claude Code leaves out `Per-component (rounded)` entirely, so the missing section is expected.